`ask-caisey.md`, part of the Claude for Financial Advisors plugin, lists three questions to CAISey, CAIS's assistant, that name no household. They carry no identity request (the sentence asking CAISey to name the household), and each opens its own thread. One asks for a fund's redemption terms: how often it redeems or repurchases, the notice period, any gate or limit, and the next window with its notice deadline. One asks which of the advisor's clients hold a fund. The third is an education question, such as what an interval fund is and how its repurchase windows work.